`requiredMinimumVersion`, the Claude Code managed setting that stops versions below a floor from starting, is meant to be revised over time. Later releases have closed additional gaps in the enforcement of managed settings, so the floor should go up as the organization approves newer builds. The key puts no cap on versions, and anything newer than the floor still starts. Adding `requiredMaximumVersion` keeps engineers within the versions the organization has assessed.